**What the NVIDIA OpenShell example demonstrates**

The NVIDIA OpenShell sandbox example uses a spawn script to show how to keep a self-hosted Claude Managed Agents (beta) sandbox from sending data out through the Claude API. It is at `managed-agents/self-hosted-sandboxes/openshell` in the `anthropics/claude-quickstarts` repository. The defense has two parts that go together. A proxy outside each sandbox forwards only that session's calls to the API, and every other route to the API is blocked.